Empty log output right after `docker compose up -d` can be a matter of timing in the MCP tunnels quickstart (Claude Platform, research preview). Startup takes a few seconds, so rerun the `docker compose logs` commands. The counts to expect are one and four. One line comes from the proxy container `mcp-proxy`, concerns the `echo` route, and reads `route configured`. Four lines come from the `cloudflared` container, each reading `Registered tunnel connection`.